`await` goes in a different place for each streaming call of the Anthropic TypeScript SDK. With `client.messages.create({ ..., stream: true })`, the call itself is awaited to obtain the stream. With `client.messages.stream()`, the call is not awaited. Event handlers are chained onto it, and the awaited step is `stream.finalMessage()`, which gives the accumulated Claude API message.

```typescript
const client = new Anthropic();

const stream = client.messages
  .stream({
    model: "claude-opus-5-6",
    max_tokens: 1024,
    messages: [{ role: "user", content: "Say hello there!" }]
  })
  .on("text", (text) => {
    console.log(text);
  });

const message = await stream.finalMessage();
```